Matrix is the Hebbia product that lets users analyze hundreds of documents simultaneously. Anthropic's case study of Hebbia lists four ways Claude helps when a user enters a query in Matrix. It generates prompts for complex analysis. It provides metadata and quick summaries through Claude Haiku (the case study gives no version number). It offers detailed analysis of technical documents. It also enables natural language interactions, so users don't need to write technical prompts.